When a finished slide deck needs fresh figures, perhaps after a new quarter, an earnings release, a comp roll or a rebasing of market data, the slides usually should stay as they are while the values change. Anthropic's anthropics/financial-services GitHub repository has a skill for this job, called deck-refresh, inside the pitch-agent plugin. A user who says "roll this forward", "refresh the comps", "swap in the new earnings" or "update the deck with Q4 numbers" is making the kind of request the skill handles, and the presentation is updated in place instead of being built again.